The effort parameter on Claude Platform sets how many tokens Claude spends on a response. With it, a developer can keep one model and still choose between a thorough answer and an economical one. Raising the level buys more capability at the price of more tokens. Lowering it sacrifices some capability, and the response arrives sooner and costs less.